**Questions and answers: N26, Claude and regulated banking**

The answers below draw on Anthropic's customer story about N26's use of the AI assistant Claude.

**What is N26?**
It is a bank with a full license and a 100% digital banking experience. Its customers, described as digital-native, are spread across 24 European markets.

**Why did N26 pick Claude?**
The bank selected it for advanced reasoning and multimodal capabilities.

**How did N26 meet its requirements as a licensed bank?**
Claude was available through AWS Bedrock in Europe. According to the story, that availability gave N26 the regulatory compliance, security and scalability it needed as a fully licensed bank.

**How long did new implementations take?**
Some moved quickly. For certain opportunities, the N26 team went from initial implementation to testing after only 1-2 weeks. Lead Product Manager Carolina Tavares described deployment in three words: "Deployment was rapid."

**Which other Anthropic products were involved?**
N26 was integrating Claude Code, with the aim of supporting its engineering teams and boosting productivity. It also planned to pioneer adoption of Anthropic's most advanced models and capabilities, a plan that covered new Claude versions and the Agent SDK for complex scenarios.

**Did the relationship go beyond using the product?**
Yes. The two companies were partnering to exchange best practices on AI development. The topics included multi-agent approaches, along with secure practices around Model Context Protocol (MCP) and agent-to-agent communication in highly regulated sectors.